**Blocking every Claude Code channel, development ones included**

An admin who wants no channels at all in Claude Code, not even those loaded for local testing, shouldn't rely on emptying the plugin list. An empty `allowedChannelPlugins` array stops allowlisted channel plugins, yet a user can still get around it with `--dangerously-load-development-channels`. Channels are the research preview MCP servers that push events into a session. For Team, Enterprise, and Console sign-ins, the configuration that also shuts out the development flag is managed settings in which `channelsEnabled` is left unset.